# QA test plan: four cases to run before a Claude Fable 5.2 release

This plan covers a Messages API application that builds its own conversation history. Several cases involve the prefix check, which returns a 400 error on Claude Fable 5.2 when `system`, `tools` or earlier messages are edited mid-conversation and thinking blocks are sent back.

**Case 1: hidden edits.** Run the prefix check failure test against the current model, Claude Fable 5.1 or Claude Opus 5.5, before production traffic moves. Add a run against `claude-fable-5-2` if the MCP connector is used with an unpinned server tool list. Only Claude Fable 5.2 blocks treat a tool list that changes between requests as an edit, so the older models won't reveal it.

**Case 2: carried-over conversations.** Continue stored Claude Fable 5.1 or Claude Opus 5.5 conversations on Claude Fable 5.2. Continuing them is supported. Include samples in which `system`, `tools` or earlier messages were changed, since these can receive the 400 "bound to a different conversation" error.

**Case 3: advisor change.** With the beta advisor tool, a Claude Fable 5.2 executor needs the advisor definition's `model` set to `claude-fable-5-2` or `claude-mythos-5-2`. Confirm that the change reaches new conversations only. It edits `tools`, so an existing conversation that returns earlier thinking blocks gets a 400 error unless `prefix_mismatch_behavior` is `"drop_block"`. For a Claude Managed Agents agent with an advisor, confirm that the advisor's `model` was updated to one of the same two IDs.

**Case 4: the earlier computer use tool.** On Amazon Bedrock, Claude Fable 5.2 and Claude Mythos 5.2 accept `computer_20251124`. For InvokeModel API calls, verify that the body's `anthropic_beta` array contains `computer-use-2025-11-24`. A pass on Bedrock says nothing about other platforms, where Claude Fable 5.2 rejects that tool with a 400 error.